Late in the afternoon, Raj finishes linking directory groups to Claude roles for his retail chain's head office. On saving, the screen alerts him that a big part of the staff is about to be dropped, although nobody has announced departures on that scale.

What Raj sees is the warning in the SCIM sync preview of Claude Enterprise. SCIM provisioning, available on the Enterprise plan, syncs members and groups from an identity provider (IdP), and the admin console previews a manual resync or a saved mapping change before it applies. If the sync would remove an unusually large share of members, the preview shows a warning. Its purpose is to catch a misconfigured mapping before it removes people who should keep access. Raj should stop and confirm that the change is intentional. Since it isn't, he cancels and checks the IdP directory and group mappings.